On Team and Enterprise plans, the remote MCP servers a person connects from the terminal are the ones the organization has added, and adding servers beyond those is something Owners can do. According to the claude.com changelog of Dec 3, 2026, this arrangement applies to the Claude Code command `claude mcp add --web`, which makes a remote MCP server a connector on a claude.ai account.